A school district's developer, Wen, wrote a script that sends snow-day notices through Zoom Team Chat in one fast loop. Partway through, the calls start failing with "Rate limit exceeded", and Wen wants to know how fast the script is allowed to go.

The Team Chat troubleshooting guide in the partner-built Zoom plugin for Claude (anthropics/knowledge-work-plugins) gives two Zoom limits under that error:

- 10 requests per second per user
- 100 requests per second per app

A rate limit caps how many requests are accepted in a given time, so Wen's loop has to respect both figures: the one for each user and the one for the app as a whole. For requests that do hit the limit, the guide's solution is exponential backoff, which retries after an error with status 429 and doubles the wait each time.